Claude Fable 5.2, Claude Opus 5.6, Claude Sonnet 5.6 and Claude Haiku 5.5 differ in price and speed, yet they have a common base of capabilities. As Anthropic's four latest large language models, each one has:

- a context window of 1M tokens
- up to 128K output tokens on the synchronous Messages API
- text and image input, with text output
- tool use
- multilingual capabilities